**`agent.message` timing after you send a message**

`agent.message` has no fixed timing in a Claude Managed Agents session with async tools. The agent might reply before the open calls end or after, and the reply might wait until a script gives output. It might also never arrive as this event, because text in a response that also starts a script, or waits for one, can go without it. While scripts are open, a message that asks for a report makes a report more likely.